Two eval runs of a Claude-powered app on unchanged code can disagree on which cases pass. Once those flips are as big as the score change from one round to the next, the hill-climbing loop has hit the noise floor for the lever it is working on. The best-so-far result gets reported, with two ways forward on offer: more reps, meaning repeated runs, or a different target. Failures explained this way fall in the variance bucket.